The repair shop indicator, defined in step 9.9 of the fictional Acme Insurance manual in the desk_agent eval (anthropics/claude-cookbooks), looks at the shop named on the claim's estimate. It counts ledger rows at that shop, for any policyholder, that carry SIU flag Y and a loss date in the 12 months ending on this date of loss. SIU is where the manual refers claims with a FRAUD verdict. The full shop name has to match, since shops with similar names are different businesses.